**The Flint plugin: building websites by conversation**

Flint is an AI website builder, and the Flint plugin, listed in the Claude plugin marketplace, makes that builder usable through natural conversation. A user who wants to build a website or manage an existing one describes the result in plain language, and Flint takes care of both the design and the implementation.

The plugin reaches Flint's platform through an MCP connection. Four kinds of work are available over that link: creating pages, updating content, redesigning sections and publishing sites. All four can be done without leaving the terminal.

Edits are carried out by background agents, which the plugin runs to make changes to Flint-managed sites. The plugin keeps track of the agents' progress while they work. When the edits are complete, it returns preview links to the user.

Three further capabilities shape how a session can be organized. First, the view is not confined to one organization, because a user can see sites across multiple connected organizations. Second, several changes can be queued up at once. Third, the timing of deployment rests with the user, who deploys to production when ready.

Taken together, the user supplies the descriptions and picks the moment to deploy, the plugin runs and monitors the agents and hands back previews, and Flint designs and implements the changes.